A user who supplied a custom protocol template in Step 0 gets that template ahead of any in the `assets/` directory, provided the file is valid. Claude is instructed to confirm the file exists and can be read at `user_provided_template.file_path`, a check that applies when `user_provided_template.provided` is `true` in `waypoints/intervention_metadata.json`. A valid file becomes the template and is marked `"template_source": "user_provided"`. This is Priority 1 in the template selection rules of Step 2, Clinical Protocol Foundation, in the anthropics/healthcare clinical-trial-protocol skill for Claude Code.